**I'm new to this. The claude-for-legal study plan talks about learning, drilling and review phases, but what would I actually be doing in each?**

Those are the three phases of the study-plan skill's normal mode, used when the exam is 4 or more weeks away. During learning, you cover one subject per ~3-5 days, mixing outlining and reading with flashcards and a few MBE or essay questions on the fresh material. Drilling brings more MBE volume, more essay practice and simulated conditions, with all subjects in rotation. Review concentrates on your weakest subtopics, full practice exams and light review of your strong areas. The weakest subtopics come from `session_history`, the list in your plan file where completed study sessions are logged.